On call for a food-delivery startup, Kenji hops between GitHub, Sentry, AWS and Slack whenever something breaks, and his services run in Docker containers. He wonders which of these Claude Code could connect to.

The `claude-automation-recommender` skill, part of the claude-code-setup plugin in Anthropic's anthropics/claude-plugins-official repository, maps such signals to MCP servers, which are external tool integrations. A GitHub repository points to GitHub MCP for issues, PRs and actions. Sentry error tracking points to Sentry MCP for error investigation, AWS infrastructure to AWS MCP for cloud resource management, a Slack workspace to Slack MCP for team notifications, and Docker containers to Docker MCP for container management. Teams using Linear for issues get Linear MCP for issue management, and a need for memory or context persistence points to Memory MCP for cross-session memory.

A general request surfaces only the top 1-2 MCP servers; asking specifically about MCP servers gives Kenji 3-5.